Making any native C++ library usable from .NET is the purpose of a C++/CLI wrapper, and the recurring patterns for writing one include Strings, Arrays, Threading, LockBits, Finalizer, `void*` and `gcroot<T^>`. They come from a guide described as having 8 patterns, which the Zoom plugin's `video-sdk/windows` skill points to. That skill, in Anthropic's `knowledge-work-plugins` GitHub repository, covers the Zoom Video SDK for Windows.